Advisor and orchestrator are the two multimodel strategies that Anthropic measured for the Claude Platform, and they differ in which model runs the agent loop. In the advisor strategy, a smaller model, called the executor, runs the loop and escalates to a frontier model on demand. In the orchestrator strategy the control flow is reversed: the frontier model runs the loop and delegates the bulk work to other models.